**Does an Agent Proxy hook see decoded paths? I'm matching on a path prefix.**

No. The self-hosted Agent Proxy hands its request hook, the executable that passes, blocks, or answers requests, paths and queries that are still percent-encoded. The destination server can change the target before routing: it can decode it, drop dot segments, repeated slashes, or `;` parameters, or ignore letter case. A plain prefix comparison can therefore miss a request that the server routes to the path you meant to protect.

Two approaches work. Match the form that the server routes on, and block any path that's still encoded after one decode. Alternatively, pass only the targets you list and block the rest.